Leftover service accounts, roles and a dead Job clutter the cluster of a coffee subscription service after an Argo CD sync broke partway. The developer has corrected the error and was about to hunt down each object by hand.

For a Claude Enterprise MCP tunnel whose sync failed at setup, one command clears what the sync left behind:

```bash
kubectl delete job,sa,role,rolebinding,netpol -n mcp-tunnel \
  --field-selector metadata.name=mcp-tunnel-setup
```

This removes the setup Job together with its log, so the error in that log must be read and corrected first. If an object stays, remove its `argocd.argoproj.io/hook-finalizer` finalizer, for example with `kubectl edit`. A new sync follows the cleanup.

Substitute the install's own name if it isn't `mcp-tunnel`. On a research preview tunnel, the steps apply only from release 3.0.0.